Logging is a Model Context Protocol (MCP) feature that specification revision 2026-07-28 deprecated. The revision suggested two replacements: writing logs to `stderr` when running over stdio, or using OpenTelemetry. Logging continues to be fully functional for the duration of the deprecation window, but new implementations should not add support for it and should pick one of those two alternatives.